# Choosing between Allow and Allow with review in a Slack channel

When a task you give Claude Tag in a Slack channel needs one of your personal connectors (the tools on your own claude.ai account), Claude asks permission in a prompt only you can see. Two answers start the work, and they differ in which results Claude holds back for you.

**Pick Allow when a screen is enough.** Claude checks each result for private or sensitive content, holds whatever the check flags, and posts the rest directly. The check looks for content such as:

* credentials and secret keys, and security incidents
* personal identifiers, protected-class information, and medical and health information
* compensation, HR and performance records
* personnel changes, including layoffs, offboarding, hiring and candidates
* customer, deal and other commercial information
* privileged legal material
* company strategy, unannounced plans and in-flight projects

**Pick Allow with review when the topic is sensitive.** Claude then holds every result until you approve it. The check is a screen, not a guarantee, and it doesn't consider whether other people in the channel have the same access you do. Use judgment about what you bring into a shared channel.

Under either choice, a held result that you approve posts in the thread where you asked.

**When Allow is missing.** On the Enterprise plan, an admin can turn on **Require human review of every message that uses personal connectors**. Claude then holds every result for the requester, not only flagged ones. The prompt stops offering **Allow**, and the **Home** tab of the Claude app in Slack stops offering **Auto mode**. With the switch off, your own choice decides what Claude holds. The same is true on the Team plan, which has no such switch.